The draft support ticket read, "Our call failed yesterday afternoon." Its author, a backend developer at a recruiting platform, had logged only the HTTP status of a failed Claude Tag API request and thrown the response body away.

Support messages about a failed request should quote its request ID, which is the `request_id` value in the response body. The developer should change the logger to keep the body of each failed response, then copy `request_id` into the ticket.

Keeping the body helps before the ticket is filed, too. Where one status has several causes, the response can hold `error.details.error_code`, with values such as `domain_read_only` or `credential_limit_exceeded` that point to a specific fix. With no code, the status is what to go by. The Claude Tag API is in beta, uses the header `anthropic-beta: experimental-claude-tag-2026-10-21`, and is available to Claude Enterprise organizations only.